A finance director named Helen wants to know what her organization gets out of Claude. She has never written a questionnaire, and she wonders whether she and the admin must invent every question from nothing.

They have a starting point, because in-app surveys for Claude Enterprise come with default questions. These surveys are short cards that members see at a natural break in their work, and the default questions focus on value. One example asks about the most valuable thing someone has done with Claude recently. Another asks what would break or slow down first if the team lost access tomorrow. The first draws out a recent piece of work that mattered to the person, and the second points to the work that depends on Claude. If a default question doesn't suit Helen's purpose, an admin can change or remove it.